A forward proxy at `10.20.0.15` listening on port `3128` has to be allowed when a new Helm install of a Claude Enterprise MCP tunnel uses the chart's egress policy. Installs that don't use the policy omit the whole block from `values.yaml`. Those that do put the proxy's IP ranges and port in `networkPolicy.egress.anthropic`, next to the list of their own MCP servers:

```yaml
networkPolicy:
  egress:
    enabled: true
    anthropic: {port: 3128, cidrs: [10.20.0.15/32]}
    mcpServers:
      - {cidr: 10.0.12.7/32, port: 9000}
```